`$` is the mods API object that Claude Code hands to each hook in a mod, a plugin whose JavaScript or TypeScript hooks module runs on events. A hook may pass `$` to a function declared at the top level of the hook's own file, and to the `read` and `update` functions that `$.state` uses. Handing `$` to a method, or to a function defined inside the hook body, fails validation when you run `claude plugin validate`. Functions imported from the mod's other files follow a separate rule: they need the `function` keyword and Claude Code v2.1.299 or later.